**Three permission policy attributes for agent tools (Anthropic Terraform provider)**

Three nested attributes represent the policy for executing an agent's `edit` or `bash` tool in the public beta Anthropic Terraform provider. They are named `auto`, `always_ask` and `always_allow`; all are read-only, and none has fields of its own. The `anthropic_beta_agents` data source groups them under `permission_policy` in each of those two tool configs within `agent_toolset_20260401`. For `edit`, the paths are:

```text
items.tools.agent_toolset_20260401.configs.edit.permission_policy.auto
items.tools.agent_toolset_20260401.configs.edit.permission_policy.always_ask
items.tools.agent_toolset_20260401.configs.edit.permission_policy.always_allow
```